Ramp, a financial operations platform that adopted Claude Code, focused on optimizing the effectiveness of its AI tools through organization-wide process changes, rather than just on helping engineers work faster. Anthropic's customer story describes this as a cycle in which engineers and AI systems improve together. Ramp foresaw engineers concentrating increasingly on high-level architecture, innovation and customer-centric problem solving while AI handles more implementation details.